Six feature areas appear under "Key features" on one corporate card platform's Claude marketplace listing: Spending, Receipts, Transactions, Accounting, Cards, and Members and teams. Together they describe what a user can query and manage from within Claude. The listing belongs to Pliant, a corporate card and spend management platform, and the six areas are those of the Pliant connector for Claude.